**My script compares `enrollment.status` to the string "enrolled" and never matches anything from the Claude Academy enrollments API. Isn't status just a string?**

No. In a response from List Academy Enrollments (`GET /v1/organizations/academy/enrollments`, beta, for Claude Enterprise organizations only), `status` is a nested object, and the value you want is in its `type` field:

```json
"status": {
  "type": "enrolled"
}
```

Compare `status.type` instead. A `type` of `"enrolled"` means the member has enrolled, `"in_progress"` means they have started a lesson, and `"withdrawn"` means they have withdrawn from the course. A separate status object covers members who completed the course. If your script meets a `type` it does not recognize, it should treat that enrollment as not completed.